An app may need to add or delete an extension's inbound block rule in Zoom Phone, add or remove phone numbers for users' customized outbound caller ID, or change line keys through "Batch update line key position and settings information" and "Delete a line key setting." It may also add, update or delete audio items, including one added for text-to-speech conversion. The Zoom plugin for Claude, in anthropics/knowledge-work-plugins, associates these APIs with the classic OAuth scope `phone:write`.